After twenty years of modal text editing, Gunnar's fingers expect his editor's movement keys wherever he types, including in Claude Code's prompt. He also pastes log text full of colons, and small picture suggestions keep popping up when a word between colons looks like a smiley name.

Two Claude Code settings fix these annoyances. `editorMode` lets him use vim key bindings in the input prompt. `emojiCompletionEnabled` lets him turn off `:shortcode:` emoji suggestions and replacement in the prompt input. As both are personal habits, he puts them in his user file, `~/.claude/settings.json`. They are allowed in any settings file, so the project file `.claude/settings.json`, the local file `.claude/settings.local.json`, and an organization's managed settings accept them as well.